The API settings page in claude.ai (**API** under **Organization settings**) is where Compliance Access Keys for the Claude Compliance API are inspected and deleted. Its **Keys** section has a **Scopes** column that lists what each key carries. The Admin keys page in the Claude Console (`platform.claude.com/keys/admin-keys`) lists Console Admin API keys and is the place to delete them. Those Console keys have no selectable scopes.